**Q: I run a multiagent Managed Agents session. If I interrupt it, does that just stop the primary thread?**

Only a single-agent session works that way. In the Claude API's beta Managed Agents sessions, a `user.interrupt` event pauses agent execution and returns control to the user, and its reach depends on the optional `session_thread_id` field:

- **Absent, multiagent session:** every non-archived thread is interrupted.
- **Absent, single-agent session:** the primary thread alone is interrupted.
- **Present:** only the named thread is interrupted.

In your multiagent setup, an interrupt without `session_thread_id` therefore pauses all threads that aren't archived. To pause one thread and leave the others alone, the interrupt has to name that thread in `session_thread_id`.